Drug/Biologics-Specific Regulatory Research is Step 2.2 of the research reference in the clinical-trial-protocol skill, part of Anthropic's anthropics/healthcare repository. It runs only if `intervention_type` is "drug" or "biologics"; the intervention's type is among the details Claude reads from `waypoints/intervention_metadata.json`. During this step Claude is told to inform the user whenever it queries a database or reviews a document. The reference's status format for a database query is:

```
🔍 Searching [DATABASE] for [terms]...
```